A brand manager at a furniture retailer hears that a draft catalogue page is being viewed by someone who was never added to the design project. She asks the IT administrator how a file could have left the project.

The administrator can check the Compliance API activity feed, which lists activities for the organization's tenant. The `design_project_artifact_published` activity (object `DesignProjectArtifactPublished`) records that a Claude Design project's content was published as a claude.ai artifact. Publishing makes a snapshot of one of the project's files viewable outside the project's sharing settings, which explains why the member list alone did not answer her question.

```http
GET /v1/compliance/activities?activity_types[]=design_project_artifact_published
```

Each record identifies the project in `design_project_id`, for example "design_proj_01HX...". The optional `project_type` says whether it was a "project", "template", or "design_system".